**Q: Half our traffic goes to Claude Sonnet 5.5 and the rest to Opus and Fable models. Is fallback credit limited to one model family?**

No. Fallback credit, the beta Claude Platform feature for retrying a refused request on another model without paying to cache the conversation twice, supports ten models across four families:

| Family | Model IDs |
| --- | --- |
| Fable | `claude-fable-5-2`, `claude-fable-5-1`, `claude-fable-5` |
| Mythos | `claude-mythos-5-2`, `claude-mythos-5-1` |
| Opus | `claude-opus-5-6`, `claude-opus-5-5`, `claude-opus-5` |
| Sonnet | `claude-sonnet-5-6`, `claude-sonnet-5-5` |

Your Claude Sonnet 5.5 traffic is covered, since `claude-sonnet-5-5` is on the list. Compare your Opus and Fable IDs against the table. Remember that support alone isn't enough: a refusal carries a credit token only if its request included the beta header `fallback-credit-2026-07-01`.